`schedule-message`, part of MakeBox's Conversations & SMS for GoHighLevel plugin, has three jobs. It schedules one GoHighLevel SMS or email for a later date and time, it shows which scheduled messages are waiting for a person, and it cancels them. Its description places these actions after approval, and lists requests such as "send this tomorrow" among its triggers.